Orders that result from a portfolio review in Claude for Financial Advisors are handled in the advisor's own custodian workflow. Staging, placing and executing trades are all outside what Claude does in that review. Although the output lists Buy and Sell rows, it remains a draft that the advisor considers. This boundary is set by the execution note of the portfolio-rebalance-review skill, whose role is limited to drafting the rebalance plan.